An IT administrator rolled out Claude Desktop with her company's own model provider. An engineer reports that Claude won't read a page in Cowork even though he typed the address himself, which he expected to be enough.

In a deployment with the organization's own model provider, the usual Cowork rules about which links Claude fetches freely and which it asks about don't apply. The admin's list of allowed hosts decides which pages Claude can fetch, so that list is the place to check for the page's host.

There is one alternative. An admin can instead set up a connector that fetches pages for Claude. In that case the connector, not the list of allowed hosts, decides which pages Claude can fetch. Before editing the list, she should confirm which of the two arrangements her company uses.